Two teams at an insurance-software company are upgrading to Claude Opus 5.6. The claims-summary team comes from Claude Opus 5.5 with a level it tuned carefully. The underwriting-notes team comes from Claude Opus 5 and never set one. Both plan to change only the model name.

Each should retest the effort parameter, which controls how many tokens Claude spends and is set with `output_config.effort` in the Messages API. For the first team, a given level on Claude Opus 5.6 doesn't produce the same amount of thinking as it did on Claude Opus 5.5, so the tuned value may no longer be the right one.

For the second team, the default has moved. Claude Opus 5.6 defaults to `medium`, one level below the `high` default of Claude Opus 5 and earlier Opus models. Start with an explicit `medium` on `claude-opus-5-6`, then compare other levels on real tasks.